Someone who wants animated text cards as a finished MP4 supplies the titles and the supporting sentences. Claude is then instructed to render that text with MegaScenes and to hand the person the link to the file. These directions come from a component of the Video Generator plugin, which MegaScenes lists in the Claude marketplace, and the component's name is motion-title-cards.